A student uses Claude without paying and wants to close his account, but he can't find a way to delete it himself. He assumes help is reserved for subscribers. Free Claude users do have support, in three forms: all help documentation, Fin (Anthropic's AI support bot), and account deletion support in cases where self-serve deletion is unavailable.

To get there, he logs in to his Claude.ai account, clicks his initials or name in the lower left corner, selects "Help," and then selects "Get help." That opens the support messenger, where he can search help resources or chat with Fin. The help articles and Fin cover his general questions, while the deletion support applies only when deleting the account himself isn't possible.